**Worked example: a CLAUDE.md file with no build command**

Suppose a repository's `./CLAUDE.md` omits the build command and describes a directory layout that has since changed. The claude-md-improver skill from anthropics/claude-plugins-official offers a way to assess it.

Its quick checklist weights four criteria High. Commands/workflows asks whether build, test and deploy commands are present, and this file falls short. Currency asks whether the file reflects the current codebase state, and the old layout fails that check. Architecture clarity (whether Claude can understand the structure) and actionability (whether instructions are executable rather than vague) are also High. Non-obvious patterns and conciseness are Medium. Full rubrics are in `references/quality-criteria.md`.

Assume the file scores 58 of 100. On the skill's scale that is a C (50-69), meaning basic info with key sections missing. The other grades are A (90-100) for comprehensive, current and actionable, B (70-89) for good coverage with minor gaps, D (30-49) for sparse or outdated, and F (0-29) for missing or severely outdated.

The changed layout counts as outdated architecture, one of six common issues the skill flags. The others are stale commands, missing dependencies, missing environment setup, broken test commands and undocumented gotchas.

Commands or workflows discovered during analysis qualify as targeted additions, as do gotchas found in code, unclear package relationships, testing approaches that work and configuration quirks. The skill's own sample proposal addresses a missing build command:

````markdown
### Update: ./CLAUDE.md

**Why:** Build command was missing, causing confusion about how to run the project.

```diff
+ ## Quick Start
+
+ ```bash
+ npm install
+ npm run dev  # Start development server on port 3000
+ ```
```
````